Volunteers by the dozen have commit access to a hiking club's trail-guide repository. The club plans to let an agent tidy the route descriptions, and the maintainer asks whether a volunteer's commit could change what the agent does.

It could. In self-hosted Claude Managed Agents, an agent can follow skills stored in the `.claude/skills` directory of its session's repositories. Anyone who can commit to that directory can therefore instruct the agent.

The server setting `git.repository_skills` (`CMA_GIT__REPOSITORY_SKILLS`) helps only in part. At its default, `true`, the server tells the session's agent to look for skills in that directory. With `false`, the server stops telling it to. The files stay in the repository, and an agent that lists them can still find a skill and follow it.

The maintainer can set `false` but shouldn't treat it as a block. Who can commit to `.claude/skills` is still what determines who can instruct the agent.